**An agent still active after its creator was locked out**

If agent activity continues after a user's Google Cloud permissions are withdrawn, this is the expected behavior. The permission check happened when the work was created and is not repeated while it runs. That holds for running sessions, and it holds for every run of a scheduled deployment, a beta feature. Rotating a service account or removing a person should therefore be followed by a look at the sessions and deployments tied to that identity. This creation-time check is how Claude Managed Agents works on Claude Models on Google Cloud (Anthropic managed), Anthropic's Claude API accessed through Google Cloud.